**Reply to a colleague: paying for Claude in Microsoft Foundry**

Hi Dana,

You asked whether we can buy credit up front for Claude in Microsoft Foundry and what accounts payable will receive.

Prepaying is not an option. Payment for Claude in Microsoft Foundry is postpaid, in arrears only, with no prepaid credits. Claude Platform on AWS follows the same rule.

Anthropic operates Claude in Microsoft Foundry, and billing runs through the Azure Marketplace. Claude Platform on AWS and Claude Models on Google Cloud (Anthropic managed) are the other Anthropic-operated platforms billed through a marketplace. Amazon Bedrock and Claude Models on Google Cloud (Google managed) belong to a different group: partners operate them, and the cloud provider invoices the customer.

The Azure bill will not quote prices per million tokens. It will carry a single line item in Claude Consumption Units (CCUs), a unit of measure used solely for Marketplace Platform invoicing. Anthropic reports the CCU quantity to the Azure Marketplace each hour, and invoices are issued once a month.

Two points matter for your forecast:

- The metered quantity excludes tax, which Azure Marketplace handles. For Claude Platform on AWS, AWS Marketplace plays that role.
- To follow spending, use Azure Cost Management, where the usage appears as aggregated CCUs.

Please set up the purchase approval as a recurring monthly charge that varies with usage.

Regards,
Marek